**Odd result: Anthropic's agent team saved only 17% from the time prompt, while the solo agent saved 47%. What's going on?**

The team started from a faster baseline. On DRACO, a deep-research benchmark, the Claude Opus 5.5 team (a lead that can start helpers, though it rarely did) needed about half the single agent's time on the typical task before any prompt change, scoring 3.3 points lower (95% interval 2.1 to 4.6 lower).

Adding the "Time matters here" sentence and an `[elapsed 252s]`-style clock then trimmed 17% of time and 20% of cost on the typical task, for 1.6 points of score (95% interval 0.3 to 2.8 lower). On Humanity's Last Exam, the team's typical time shifted 3% or less and its score showed no clear change.